**How long a departing developer's session lasts**

When someone leaves the team, their Claude apps gateway session may not stop the moment you act. The two steps to take are disabling the person's account in the identity provider (IdP) and revoking the refresh token it issued to them. What ends the session is the IdP turning down the next refresh. Provided that refusal happens, the remaining time is bounded by the gateway's session lifetime setting, `ttl_hours`.